**Do I have to explain my project's build steps and layout to Claude Code at the start of every session? It's getting old.**

No. Run the `/init` command inside Claude Code:

```
/init
```

It scans the project and writes a file named `CLAUDE.md` containing the build commands, architecture and conventions. Every future session loads that file automatically, so Claude starts with context about the repo.

You don't need to repeat the command each session. Run it once, early, in any repo that you expect to work in more than once. Afterward, keep `CLAUDE.md` under two screens long, because a longer file gets skimmed.